Students on a programming-contest practice site submit solutions in Go, Rust, Java and C++. The site's creator wants an agent to compile each submission and explain any errors, and she dreads assembling four toolchains on one machine.

A cloud sandbox in Claude Managed Agents (beta) is an isolated Linux container on Anthropic-managed infrastructure, and it arrives with these toolchains installed:

| Language | Version | Build and package tools |
| --- | --- | --- |
| Go | 1.27 | Go modules |
| Rust | Stable toolchain (rustup) | Cargo |
| Java | OpenJDK 21 | Maven, Gradle |
| C/C++ | GCC 13 and Clang | make, CMake, Ninja |

She runs the agent in a `cloud` environment, and it can compile all four languages with no installation step. Telling students these versions keeps their submissions matched to the compilers. The list does not hold for self-hosted sandboxes, which contain whatever the worker provides.